Judging social media results calls for follower growth, top-performing posts, click-through rate, impressions and reach, and an engagement rate built on likes, comments and shares. Judging an email program calls for counts of messages sent, delivered and bounced, together with open, click-through, unsubscribe and conversion rates. These two sets form the social and email channel reports in the performance-report skill of Anthropic's Marketing plugin, published in the knowledge-work-plugins GitHub repository.